Tomás administers a handful of Linux machines for a small analytics team. They can already reach the team's git server, because an SSH agent on each host holds a key. He needs his custom clone script to authenticate, and he has no service that mints credentials for individual sessions.

His machines are runners in a Claude Code self-hosted environment, a public beta on Team and Enterprise plans that runs cloud sessions on your own infrastructure. The clone script is the `checkout` lifecycle hook, placed in the directory given to `--hooks-dir`, and it has two ways to authenticate git. One is a per-session clone credential derived from the session's identity. The other, which suits Tomás, is to fall back to whatever git authentication the host already has, such as an SSH agent, a credential helper, or `.netrc`. His hook clones `CLAUDE_RUNNER_REPO_URL` into `CLAUDE_RUNNER_CHECKOUT_PATH` using the agent's key.